**`unreadable reply` in Claude Code's proxy refusal message**

`unreadable reply` can appear where the HTTP status normally sits in Claude Code's "proxy refused the connection" error for artifact content. Other text ending in `readable reply` means the same thing: the server at the proxy address didn't answer with an HTTP status line. Check two things. The address in `HTTPS_PROXY` or the related proxy variable must be an HTTP proxy, and that proxy must be running.